**No recompile when a tool is discovered, on Claude 5.5 and earlier**

A developer who loads tools on demand might expect extra grammar compilation, since tools enter Claude's context at different times. On Claude 5.5 and earlier models, the Claude API avoids this: it builds the grammar from the entire list of tools, deferred ones included. The grammar in question is the one for strict mode, and the on-demand setting is `defer_loading`, the tool search flag. Using the two together causes no recompilation on those models.